Claude Code's background service is detached: it comes up when needed, keeps running after the shell closes, and doesn't read shell profiles again. Exporting a launcher path in the shell is therefore insufficient for wrapping it. The path has to live in a settings file, which is `~/.claude/settings.json` on a single machine or managed settings for an organization-wide deployment. In either file it goes under `env`:

```json
{"env": {"CLAUDE_CODE_PROCESS_WRAPPER": "/opt/corp/launcher"}}
```

The variable shown, `CLAUDE_CODE_PROCESS_WRAPPER`, takes effect from v2.1.208 on platforms other than Windows.